**What do `metadata`, `display_name` and the dates look like on a vault?**

*I'm building a little admin page that shows our Claude Managed Agents vaults. Is `metadata` a plain string? And are the dates Unix numbers?*

Neither, judging by the example response of the Claude API's beta Retrieve a Vault endpoint, `GET /v1/vaults/{vault_id}`. There, `metadata` is a JSON object of keys and values: `{"environment": "production"}`. The `display_name` field carries a readable name, "Example vault" in that response, which suits a label on your page. Both `created_at` and `updated_at` are timestamp strings in the form `2026-03-15T10:00:00Z`. All four are fields of the `BetaManagedAgentsVault` object, which represents a store of credentials that agents use during sessions.